Signing in at https://platform.claude.com may not be enough on its own: a developer whose Claude Console organization has already been given access also has to switch to that organization. A developer with no such organization asks the Anthropic account team for access instead. Both routes lead to self-hosted Claude Managed Agents, which is available on request.